**The nightly archive job suddenly rejects even tiny files**

For months, a genealogy service has uploaded scanned records for Claude to work with and has never removed any. One night all uploads start failing with a 400 error, including files of a few kilobytes. The on-call developer suspects a size problem.

The Files API has two storage limits, each with its own status code. A single file over 500 MB returns a 413 error. An organization that has reached its 1 TB total storage limit gets a 400 error. Small files failing with 400 point toward the second limit, although other problems, such as an invalid file name, also return 400.

Deleting unneeded files with `DELETE /v1/files/{file_id}` clears them out, and deletion can't be undone. For future uploads, an `expires_in_seconds` value between 3,600 and 7,776,000 makes files expire and leave the storage quota.